While preparing a briefing on AI vendors in finance, a trade journalist is confused: one interviewee said he picked a model from a menu, while another said the same model was working behind the scenes. Both can be right about Hebbia. Anthropic's case study on Hebbia describes the company's relationship with Claude as twofold. First, Hebbia offers Claude as a model choice for its customers, who select it for analysis tasks such as work on technical documents, credit agreements or legal documents. Second, Hebbia uses Claude internally to power core platform features. The cornerstone of that internal use is meta-prompting, meaning prompts that generate other prompts, which Product Manager Divya Mehta said is all done using Sonnet. The journalist can report the customer option and the internal use as two separate roles.